**Decision guide: matching a Zoom Meeting SDK Windows symptom to its likely cause**

The Zoom plugin, a partner-built Claude plugin in Anthropic's knowledge-work-plugins GitHub repository, ships a `RUNBOOK.md` in its meeting-sdk/windows skill. Titled "Meeting SDK Windows 5-Minute Preflight Runbook", it is meant to be used before deep debugging begins. Its fast decision tree sorts failures into three branches.

**If you see 401 or signature errors,** the runbook directs you to three suspects: the claims in the signature that the backend produces, time skew, or a mismatch in the app credentials.

**If the UI loads but cannot join the meeting,** look for a wrong role, ZAK or password field. Invalid meeting data is the other cause that the runbook names for this branch.

**If events behave at random,** inspect the listeners. They may have been attached multiple times, or they may have been detached too early.

The first two branches lead back to the runbook's list of required credentials, which is useful to have open while triaging:

- The Meeting SDK app credentials are a Client ID and a Secret.
- The Meeting SDK signature/JWT is generated on the backend.
- The meeting identifiers are `meetingNumber` and the password.
- A ZAK is included for host start flows when needed.

A signature error sends you to the first two items on that list, while a failed join from a loaded UI sends you to the last two and to the role being used.